**Inside one `/v1/messages` request with the advisor tool**

A call to the advisor tool (beta) starts a separate inference pass on Anthropic's servers. The advisor model receives the transcript of the executor model, the one doing the task, as quoted context. Its response goes back to the executor as an `advisor_tool_result` block, and the executor keeps generating with the advice in view. A single `/v1/messages` request covers the entire sequence, so your application makes no extra round trips. One exception exists: a turn that pauses mid-call must be resumed with a follow-up request.